**SCIM enterprise extension paths for Claude smart reports**

The SCIM enterprise extension carries the department and cost center values that Claude Enterprise organizations use to filter smart reports. The attribute paths are:

- Department: `urn:ietf:params:scim:schemas:extension:enterprise:2.0:User:department`
- Cost center: `urn:ietf:params:scim:schemas:extension:enterprise:2.0:User:costCenter`

Whatever value is sent in the attribute is what the filter displays. Send a name, for example "Finance," rather than a code, unless the code is what you want people to see.